One Claude Console status in the Enterprise Frontier Safeguards beta tells you that a delete of a storage destination, the entry for your own bucket, is still being finished by Anthropic. You can't use a destination in that state, whether the bucket is on Amazon S3 or on Google Cloud Storage. Under **Storage destinations** on the Data retention page, such a destination carries the status **Deleting**.